**How many ways can a custom tool call be turned down?**

*Writing tests for our Claude Managed Agents TypeScript client. I want one test per refusal path, with the outgoing events asserted.*

You need two tests, distinguished by the `evaluated_permission` field on the `agent.custom_tool_use` event.

1. **Already denied.** Your client should send nothing at all, since the server answers the call itself.
2. **`"ask"`, then approval refused.** Your client sends a single confirmation:

```typescript
await client.beta.sessions.events.send(session.id, {
  events: [
    { type: "user.tool_confirmation", tool_use_id: event.id, result: "deny" }
  ]
});
```

Both tests share two assertions: the tool function was never executed, and no `user.custom_tool_result` event went out. That event carries a tool's output, and a refused call gets none from the client on either path.